**Safe to write a parser that assumes zero web search results when they're excluded?**

*Experienced with the Claude API, new to `web_search_20260318`. I'd like to delete my result-handling branch after setting `"response_inclusion": "excluded"`.*

Keep the branch. That setting, available on `web_search_20260318` and later, removes only the search blocks consumed by a code execution call that completed in the same response. Two kinds of results always arrive in full regardless of it:

- Results from direct calls, where Claude used web search without going through code execution.
- Results from code execution calls that paused before completing.

The API returns these so that you can send them back in the next request. Your parser should expect them even with `"excluded"` set, and your code should retain them for the follow-up request.